**Writing the client secret helper script for Claude Desktop. Output format? Timeout? How often does it run?**

The script supplies the OAuth client secret for a managed MCP server, and it must print exactly one JSON object on stdout, with the secret as the value:

```
{"clientSecret": "…"}
```

It has to exit with code `0` within 30 seconds. Expect it to run repeatedly, not once at setup: Claude Desktop runs the script each time the server connects and each time it refreshes its sign-in in the background. The script's full path on the device goes in the **Client secret helper script** field.